**Q: I assumed I'd need to write out a name, description and argument list separately for each MCP prompt. Where do those go in the Python SDK?**

The MCP Python SDK can take all three from the function you decorate with `@mcp.prompt()`:

```python
@mcp.prompt()
def book_team_meeting(day: str) -> str:
    """Book the team meeting. Give the day as a date like 2027-03-01."""
    return f"Find an available room for eight people at 9:00 a.m. on {day}."
```

- The function's name, `book_team_meeting`, becomes the prompt's name.
- The docstring, the text in triple quotes, becomes the prompt's description.
- Each parameter, here `day`, becomes an argument: an input that a person fills in each time the prompt runs.

A prompt is the saved message your MCP server offers, and its text is whatever the function returns.